**Troubleshooting: one customer triggered enforcement on our whole Claude API organization**

*Symptom.* Your product serves many customers through one Anthropic organization. Requests from a single customer led to a safety enforcement action, and it applies to the organization as a whole. You had been setting `metadata.user_id` on requests.

*Cause.* Requests from end customers (the people or companies using Claude through your product) all arrive under your organization. Anthropic's automated safety classifiers run over that API traffic. If you have no user profiles, a free-text `metadata.user_id` is the most that distinguishes one customer from another, so the behavior of one can bring an action against everyone's traffic.

*Change to make going forward.* Give each end customer a Claude Platform user profile, created with `POST /v1/user_profiles`. A restriction or ban can then apply to the one user profile involved. In that case, requests from your other end customers are not affected.

*"We don't want to send customer details."* You don't have to. No identifying information is required and every field is optional, so this body is enough:

```json
{}
```

The response contains the new user profile and its `uprof_` ID.

*"Will this change what we pay?"* By themselves, user profiles leave billing and pricing as they are. One connection to billing exists: if you use Linked billing, the user profile is also how you identify which customer to bill.